# Troubleshooting: Finding the Right Lesson in Claude with Amazon Bedrock

Several topics in the Claude Academy course Claude with Amazon Bedrock appear under similar names or in unexpected sections. These entries sort them out.

**"Two lessons mention structured data."** "Structured data" is the last lesson of "Working with the API," directly after "Controlling model output." "Structured data with tools" belongs to "Tool use," between batch tool use and flexible tool extraction.

**"Multi-turn conversations seem to be listed twice."** The first treatment is in "Working with the API," after accessing the API and making a request. "Multi-Turn conversations with tools" is a separate lesson in "Tool use." It follows the lessons on tool functions, JSON Schema for tools, handling tool use responses, running tool functions and sending tool results, and it precedes adding multiple tools.

**"System prompts are missing from the prompt engineering section."** They are taught in "Working with the API," alongside temperature and streaming. "Prompt engineering" covers clarity and directness, specificity, XML tags for structure, and examples.

**"The text editor tool is not under Features of Claude."** It is the final lesson of "Tool use," just before that section's quiz.

**"Prompt caching is not in the API section."** Look in "Features of Claude," where one lesson covers prompt caching and the next covers its rules. Extended thinking, image support, PDF support and citations are the other four lessons of that section.